**`disableSideloadFlags` and local Code sessions in the Claude desktop app**

`disableSideloadFlags`, a managed Claude Code setting, affects the desktop app when it is deployed to a device through MDM, OS-level policy or a managed settings file. The app then withholds the plugins it manages itself, including those synced from claude.ai and those the organization deploys through the app, from Code sessions on the user's machine. These sessions also start without the skills enabled for the user's claude.ai account. Plugins that Claude Code installs from marketplaces in managed settings still load. Before Claude Desktop v1.37937.0, such sessions failed at startup instead.